Tasks like "Pull the events for session `session_01...` and tell me where the agent got stuck" can be requested in plain language, with no integration code to write. The same goes for uploading a folder's PDFs to the Files API and getting their IDs back, or finding out which recent agent sessions ended in errors. The prerequisite is an installed and authenticated `ant` CLI, the command-line tool for the Claude API. The tool doing the work is Claude Code, which issues the `ant` commands and reads their structured output.